Fourthwall is a plugin listed in the Claude marketplace under the tagline "Make custom merch & streetwear". Its listing describes it as a way to make custom apparel, merch and streetwear with Fourthwall "right inside Claude", so the work of creating a product takes place in the conversation itself. The marketplace page for the plugin offers an "Add to Claude" button.